A user who wants several MakeBox plugins for GoHighLevel in Claude might ask how many MakeBox plans that takes. The answer given on claude.com is one: a single MakeBox plan is said to cover all the MakeBox tools and all MakeBox plugins for GoHighLevel. This claim appears in the marketplace listing of the deal-focused plugin called Sales Pipeline for GoHighLevel.